To read the `consecutive_failures`, `last_fetched_at` and `next_poll_at` values for an external OIDC identity provider registered with the Claude API, retrieve its federation issuer through the beta call `GET /v1/organizations/federation_issuers/{federation_issuer_id}`. That call needs an OAuth access token with the `org:admin` scope and refuses Admin API keys. In the returned `BetaFederationIssuer`, the three values are nested together under `poll_status`.